**Can I pin a field to one exact value, like a version number?**

*Every record Claude returns should carry `schema_version` 2.*

Yes, with `const`. In Claude's structured outputs, `const` fixes a single value and `enum` lists several allowed ones, and the output matches them exactly.

```json
{
  "type": "object",
  "properties": {
    "schema_version": { "const": 2 },
    "priority": { "enum": ["low", "high"] }
  },
  "required": ["schema_version", "priority"],
  "additionalProperties": false
}
```

The values may only be strings, numbers, booleans or nulls. An enum that contains complex types gets a 400 error from the Claude API. JSON outputs and tools with `strict: true` share this limitation, and some rules and limits differ if you call Claude 5.5 or an earlier model.